An environment, in Claude Managed Agents, describes how a container should be set up. It works as a template: a developer defines it once and reuses it whenever containers are spun up in Anthropic's infrastructure. Three operational jobs stay with Anthropic, namely scaling, container lifecycle and work orchestration. Several environments can exist side by side, one per use case. An environment for data visualization and another for web development, for instance, can each carry their own set of packages.